Fatima maintains the server that links her company's inventory system to AI assistants. She is deciding whether to build against the newest version of the protocol and needs to know whether Claude can handle it. Anthropic answered this in its announcement "Build plugins for Claude", dated September 25, 2026: Claude supports the latest MCP spec, which is commonly referred to as MCP 2.0 and includes a stateless core. This matters for anyone making a plugin, since plugins package MCP connectors, Agent Skills, or both. Fatima can therefore target MCP 2.0 for her remote MCP server. Anthropic also said at that date that support for more MCP features and extensions was coming soon.